Right after her Windows coaching app reports that recording started, Lucia's indicator still shows "not recording." She suspects a bug in the starter code.

The code is the `RecordingManager` class from the Zoom plugin's cloud recording example for the Zoom Video SDK, in Anthropic's knowledge-work-plugins repository. Its `IsRecording()` method returns the `m_isRecording` flag. That flag is not changed when `startCloudRecording()` returns success. It becomes true only when the `RecordingStatus_Start` status arrives in `OnRecordingStatus()`:

```cpp
case RecordingStatus_Start:
    std::cout << "Recording started" << std::endl;
    m_isRecording = true;
    break;
```

The flag is set back to false in three places: after a successful `stopCloudRecording()` call, on `RecordingStatus_Stop`, and on `RecordingStatus_DiskFull`. If Lucia reads `IsRecording()` before the start status has arrived, she gets false. Updating her indicator when that status arrives matches how the example tracks state.